**`mcp_oauth_validate` and the other credential methods**

`mcp_oauth_validate` is the seventh method on credentials in Claude Managed Agents (beta), spelled `McpOauthValidate` in Go. The other six create, retrieve, update, list, delete and archive a credential. Credentials are nested under vaults, so every call path passes through the vaults resource.

```
Python / TypeScript: client.beta.vaults.credentials.create / retrieve / update / list / delete / archive / mcp_oauth_validate
Go:                  client.Beta.Vaults.Credentials.New / Get / Update / List / Delete / Archive / McpOauthValidate
```